**Q: Performance hit from bringing my own key to Claude?**

It can add a little latency when stored data is read or written. With customer-managed encryption keys (CMEK), Anthropic encrypts stored data with data keys, and your key wraps (encrypts) those data keys. Because your key never leaves your key management service (KMS), each wrap or unwrap is a round trip from Anthropic to that KMS.

Location plays a part too. On Claude Platform and Claude Enterprise, Anthropic runs all encryption operations in US regions, and a key hosted outside the US is allowed at some cost in latency.